**Q: How does the Chat SDK × Managed Agents quickstart show live tool activity? Is it mixed into the chat stream?**

It runs on a second lane, because the Chat SDK web adapter v1 carries message text only, with no tool or data parts. The bridge to Managed Agents reports events through the `TurnHooks.activity` callback: `agent.tool_use` with a short input hint, `agent.tool_result`, `agent.thinking`, `span.model_request_start` and retries. `src/app.ts` fans them out per thread on this route:

```
GET /api/activity?conversation=...
```

The page tails that feed with an `EventSource` while a turn runs. The feed stores nothing, so a tab that attaches mid-turn sees only the rest of the turn.